`ToolParam` is the Python SDK type for a tool definition in the Claude Messages API. A definition has a `name`, a `description`, and an `input_schema` written in JSON Schema that describes the tool's arguments:

```python
get_record: ToolParam = {
    "name": "get_record",
    "description": "Get a product or supplier record by ID.",
    "input_schema": {
        "type": "object",
        "properties": {"id": {"type": "string"}},
        "required": ["id"],
    },
}
```

This example declares one required string argument, `id`. A request offers the tool with `tools=[get_record]`.